Covering a tool's whole API surface up front means securing and maintaining code that nothing uses, so extra endpoints should wait until a need appears. A request like "Connect ServiceTrade" gives no way to tell when the job is finished. A daily pull of open work orders with customer, description and assignee, feeding the morning brief, can be built quickly and checked against a known answer. This limit on scope applies to every build path in the build-connector skill of Anthropic's Small Business plugin.